A high school computer science teacher, Mr. Okafor, read that he can pick a different Claude model by typing a short command. He is new to Claude Code and doesn't know where that command is supposed to go.

The command is `/model`, and it belongs inside a Claude Code session, so a session has to be running first. There are two ways to start one. In Claude Desktop, he opens the "Code" tab. In a terminal, he runs:

```bash
claude
```

Either route gives him a Claude Code session. From there he types `/model`, selects a model from the interactive menu that appears, and the choice takes effect right away. Typing `/status` in the same session tells him which model is currently active.